`resources->list` and `resources->update`, both under `$client->beta->sessions` in the PHP SDK, work as a pair to replace the GitHub token of a repository mounted on a Claude Managed Agents (beta) session. The list call finds the repository resource's ID, and the update call sets the new token on it. Index `0` is correct only when the repository is the first entry in the list.

```php
$listed = $client->beta->sessions->resources->list($session->id);
$repoResourceId = $listed->data[0]->id;

$client->beta->sessions->resources->update(
    $repoResourceId,
    sessionID: $session->id,
    authorizationToken: 'ghp_your_new_github_token',
);
```